HIPAA readiness has a scope defined feature by feature. For the Claude API at `api.anthropic.com`, it applies to the features that the feature eligibility table lists as eligible. Claude Platform on AWS is covered for those eligible features that it supports, and the same holds for Claude Models on Google Cloud (Anthropic managed). HIPAA readiness is Anthropic's arrangement for handling protected health information (PHI), and the AWS and Google Cloud offerings each have their own requirements and setup guidance.